Bogdan looks after the firewall for a Windows fleet at a mapping company. After deploying Claude Desktop with the tightest example settings, he spots requests going to DigiCert, a destination he never listed, and he wants to block them without breaking the app.

These are certificate checks, and they continue under the Locked down security profile for Claude Desktop on third-party (3P), the example configuration for air-gapped or maximally restricted environments. On Windows, the app has Windows ask DigiCert whether the certificates that signed the app are revoked.

Bogdan can block the requests, and the way he does it matters: the firewall should reject them immediately. The app then runs without the check. His choice is between allowing the traffic to DigiCert and keeping the revocation check, or rejecting it at once and running Claude Desktop without that check.